**I've used AI tools for years and mostly they just hand me output. Has anyone reported actually learning technical skills by working with Claude Cowork?**

Larisa Cavallaro, AI Automation Engineer at Zapier, reported exactly that in Anthropic's customer Q&A on Claude Cowork. Beyond analysis, she said, the tool "opened doors I didn't expect." She named four things she had learned: how to work with new file types, how to push code to GitLab, how to host projects on Vercel, and how to understand security standards. On the last point she was specific, saying she reached a level of understanding she didn't have after four years working in security. These are her own observations about her experience with Cowork.